**`group_by[]` with `model` in the Messages Usage API**

`group_by[]` is a query parameter of Anthropic's Admin Messages Usage API (`usage_report/messages`). Setting it to `["model"]` splits Claude API token usage by model, and each result then identifies its model in the `model` field. The Claude Cookbook's Python example builds these parameters, where `start_time` and `end_time` are UTC datetimes at the start of a day:

```python
params = {
    "starting_at": start_time.strftime("%Y-%m-%dT%H:%M:%SZ"),
    "ending_at": end_time.strftime("%Y-%m-%dT%H:%M:%SZ"),
    "group_by[]": ["model"],
    "bucket_width": "1d",
}
```